A software engineer at a startup is building a product for lawyers. She has no law degree and assumes that a library of expert legal instructions for AI would be meant only for attorneys at firms.

The Lawve AI listing in the Claude marketplace says otherwise. It invites users to "Bring expert guidance into your workflow" and names three audiences: people at a law firm, people working in-house, and people building legal tech. The engineer falls in the third group. The guidance arrives as skills, which are practitioner-authored instructions for specific workflows such as contract review or NDA analysis. The listing says their authors include legal technologists alongside practicing lawyers and in-house counsel. She uses Lawve AI the same way a firm lawyer would, by searching the catalog from inside Claude and previewing the instructions of a skill that fits her task.